**An announcement and a price list answer different questions**

Amazon Bedrock is one way to reach Claude models, and its `bedrock-runtime` endpoint serves them through two APIs, `InvokeModel` and `Converse`, with AWS event-stream encoding. Reading material about this route comes in more than one kind, and a student of the platform should be able to tell the kinds apart.

The first kind is the launch announcement. When Claude Sonnet 4.5 became available on Amazon Bedrock, the AWS blog introduced it in a post called "Introducing Claude Sonnet 4.5 in Amazon Bedrock". Its address is https://aws.amazon.com/blogs/aws/introducing-claude-sonnet-4-5-in-amazon-bedrock-anthropics-most-intelligent-model-best-for-coding-and-complex-agents/. The post concerns one named model, Claude Sonnet 4.5, and AWS rather than Anthropic hosts it.

The second kind is the pricing reference. A developer who asks "what will these `bedrock-runtime` calls to Claude cost?" can turn to the Amazon Bedrock pricing page, which AWS keeps at https://aws.amazon.com/bedrock/pricing/. Anthropic contributes as well: the Claude Platform documentation has an entry named "Cloud platform pricing", and that is where Anthropic gives its pricing details for Claude through Bedrock.

**Review questions**

*Who published the introduction of Claude Sonnet 4.5 on Bedrock?* AWS did, on its blog.

*Which AWS address ends in `/bedrock/pricing/`?* That is the Amazon Bedrock pricing page.

*What title should a reader look for to find Anthropic's pricing details for Bedrock?* The title is "Cloud platform pricing".